**Release checklist: shipping a meeting summarizer on Claude Sonnet 5**

Run these checks on any Claude API service arriving from Claude Sonnet 4.6.

**Request settings**

- [ ] *Search the codebase for `budget_tokens`.* It belongs to manual extended thinking, `thinking: {type: "enabled", budget_tokens: N}`, which was deprecated on Claude Sonnet 4.6 and no longer exists on Claude Sonnet 5, where it returns a 400 error. Switch to adaptive thinking and use the effort parameter, which trades intelligence against token spend.
- [ ] *List the calls that send no `thinking` field.* They ran without thinking on Claude Sonnet 4.6 and run with adaptive thinking on Claude Sonnet 5.
- [ ] *Revisit `max_tokens` on each of those calls.* The limit is hard, and thinking counts against it along with the response text.
- [ ] *Try thinking on at lower effort levels* for calls that previously had thinking off.

**System prompt**

- [ ] *Count how often thinking blocks appear.* A large or complex system prompt can lead Claude Sonnet 5 to emit them more often than wanted. The triggering is steerable with guidance like this:

```text
Thinking adds latency and should only be used when it will meaningfully improve answer quality, typically for problems that require multistep reasoning. When in doubt, respond directly.
```

- [ ] *Measure performance before and after that edit,* as with any prompting change.
- [ ] *Read sample summaries for a recurring kind of padding,* such as over-explaining each decision. To curb it, show Claude Sonnet 5 a summary at the level of concision you want. Demonstrations of good output tend to be more effective than bad examples or "don't" instructions.